**I'm new to property law and have been asked to summarize sublease agreements with Claude. What should I even be asking it to pull out?**

Six groups of details make a good example set for a sublease summary with Claude:

- **Parties involved:** the sublessor, the sublessee, and the original lessor.
- **Property details:** address, description, and permitted use.
- **Term and rent:** start date, end date, monthly rent, and security deposit.
- **Responsibilities:** utilities, maintenance, and repairs.
- **Consent and notices:** the landlord's consent and the notice requirements.
- **Special provisions:** furniture, parking, and subletting restrictions.

Treat these as key points you might want, not a mandatory schema. A document has no single correct summary, so identify the specific information that your own readers need.